**Q: Can Claude look through my Google Drive files? What do I need?**

Yes. Use the Google Drive connector in the Claude apps, which lets Claude search your Drive and read the files in it. A connector is the link between Claude and an outside service.

Google Drive is a separate connector from Gmail. If you already connected Gmail, that connection gives Claude your email, and the Drive connector is the one meant for finding and reading documents stored in Drive. Pick by where the information lives: a message thread calls for Gmail, and a file saved in Drive calls for Google Drive.